`tres-onboarding`, the skill that orchestrates full entity onboarding in the TRES Finance plugin for Claude Code, supports pausing and resuming. Interruptions are expected especially around Steps 6-7, where the user labels contacts offline. The skill tells Claude to keep track of which step was last completed. When the user returns and says something like "continue onboarding" or "where were we with onboarding [entity]?", Claude is to pick up from the next incomplete step.